A neighbourhood tool library records every drill and ladder loan in `loans.csv`, stored on its web server. Its developer wonders how to hand that file to an agent that flags overdue items.

With Claude Managed Agents (beta), this takes two steps. Upload the file through the Files API first; the `id` on the returned object is the `file_id`. Then list it as a file resource, an entry of `type: "file"` in the `resources` array when the session is created. In TypeScript:

```ts
const file = await client.beta.files.upload({
  file: fs.createReadStream("loans.csv"),
});

const session = await client.beta.sessions.create({
  agent: agent.id,
  environment_id: envId,
  resources: [{ type: "file", file_id: file.id }],
});
```

The entry may also carry `mount_path` to choose where the file appears. Order matters, since the upload has to exist before the session refers to it, and a bad `file_id` surfaces on the create call.